**Tools in the Rystad Energy - Ask Data plugin**

Tool names for the Rystad plugin in Claude?

There are two. Rystad Energy - Ask Data, listed in the Claude marketplace, provides these tools:

```
cube_search
get_cube_data
```

The "cube" in both names refers to Rystad Energy's data cubes, its proprietary datasets such as UCube and PowerCube. As a whole, the plugin finds which cubes in your subscription can answer a question and queries a cube to return figures with the dimensions, units and filters used. The connector is read-only, so it does not change anything in your Rystad account.